**What goes inside the `with` block when streaming Claude's thinking summary?**

*Q: I've got `client.messages.stream(...)` open in Python with summarized thinking requested. Now I'm staring at an empty body. Which events do I care about?*

Two event types do the work. `content_block_start` marks a new block, so print its type as a label. `content_block_delta` carries the content, either as a `thinking_delta` (the summary of Claude's reasoning) or a `text_delta` (the answer).

```python
with client.messages.stream(
    model="claude-opus-5-6",
    max_tokens=16000,
    thinking={"type": "adaptive", "display": "summarized"},
    messages=[{"role": "user", "content": prompt}],
) as stream:
    for event in stream:
        match event.type:
            case "content_block_start":
                print(f"\n[{event.content_block.type}]")
            case "content_block_delta":
                delta = event.delta
                match delta.type:
                    case "thinking_delta":
                        print(delta.thinking, end="", flush=True)
                    case "text_delta":
                        print(delta.text, end="", flush=True)
```

Here `client` is `anthropic.Anthropic()` and `prompt` is your question. Claude Opus 5.6 sends the summary after its reasoning ends, so expect a pause before it prints.